# Support note: restart, update or clear the cache in Claude for Android

Three maintenance actions come up when Claude for Android has trouble working with a phone's apps. Two are general, and one is tied to a particular symptom.

**Restart Claude for Android.** This is a general fix for issues with the app integrations, which cover messaging, email, calendar, alarms, timers, location, maps and Health Connect (Android's health data platform, available in beta on Pro, Max, and Ultra plans). It is also one of the steps to take when Claude isn't offering to use your apps at all.

**Update Claude for Android.** The other general fix is to install the latest version from the Google Play Store.

**Clear the cache.** This step is suggested for one symptom: sharing options don't appear for a message or email that Claude drafted. It is done in Android's device settings. Find "Claude" in the app list there, open "Storage & cache," and tap "Clear cache." Check as well that messaging and email apps are installed and set up on the phone.

Consider a user who reports, "Claude wrote my message, but I get no option to share it." A helper would ask whether a messaging app is installed and set up, then walk the user through clearing the Claude cache. Messages and email need no permissions because they use Android's sharing system, so there is no permission to grant. If the problem remains, the helper would suggest restarting Claude for Android or updating it from the Google Play Store.